**Q: The solo setup in the litigation-legal plugin only handles contingency practices, doesn't it?**

No. The solo path of the `/cold-start-interview` skill in Anthropic's claude-for-legal repository treats fee structure as the main driver and offers four types, from which you pick the one that fits most of your work: contingency, hourly/retainer, flat fee and mixed. Contingency is the default assumption only for plaintiff-side personal injury, employment and consumer work. For contingency, the skill asks for your standard percentage, pre-suit vs post-suit rates, cost-advance posture (client, firm or hybrid), and the exposure at which you stop taking a case on contingency. Hourly/retainer covers the hourly rate, standard retainer and trust-account mechanics. Flat fee covers matter types and fee range.